**Q: A colleague told me that peptides designed by Basecamp Research's EDEN model have actually been tested, both in the lab and in mice. Is that what the company says?**

Yes, Basecamp Research reports both kinds of result. Its Claude marketplace listing for the EDEN by Basecamp Research connector states that 97% of EDEN-designed antimicrobial peptides (AMPs) are active in the lab. It also states that one candidate showed efficacy in mice comparable to last-resort antibiotics. The two claims have different scopes: the 97% figure refers to lab activity across EDEN-designed AMPs, whereas the mouse result concerns a single candidate. Both are the company's own claims about EDEN-AMP, the connector's antibiotic design capability, which is for research use only.